**Surely new scan statuses or error codes only arrive with a new API version? Our deserializer rejects anything outside today's set.**

That assumption doesn't hold for the Plugins API for Claude Enterprise. Any of its string values might gain new values at any time. That covers scan fields and error codes, along with component types, `reach`, and a marketplace's `source`.

Loosen the deserializer so that these fields accept arbitrary strings, and treat a value you don't recognize as you would any unknown string rather than failing. For an unfamiliar `error.details.error_code` in particular, handle the error the way you handle its HTTP status.